About 15 minutes, one queue cycle, is how long the fictional merge-queue example in Anthropic's On-Call Kit allows for depth to begin falling once a stuck head PR has been evicted. A queue that still isn't draining shows the head was not the cause, so the first checks are rerun with capacity ruled in. On paging, long waits during a visible merge wave earn only a morning-log entry, whereas a complete stall with rising depth is page-severity under `ONCALL.md`. These rules form the Escalation part of `skills/triage/references/merge-queue.md`.